**Q: I think the Readwise plugin for Claude can pull up my daily review as well as work with highlights. Have I got that right, and what are those tools called?**

A: Yes. The Readwise plugin in the Claude marketplace has six tools with the `readwise_` prefix, five for highlights and one for the daily review:

```
readwise_search_highlights
readwise_create_highlights
readwise_list_highlights
readwise_update_highlight
readwise_delete_highlight
readwise_get_daily_review
```

The daily review tool is the last one, `readwise_get_daily_review`. The other five search, create, list, update and delete highlights. The names differ in number: the search, create and list tools end in the plural `highlights`, while the update and delete tools end in the singular `highlight`.